Nothing unreleased may be used or mentioned in a setup, skill or demo submitted to Anthropic's Claude Code playground on GitHub, and every model involved must be a public one. Both halves of the condition apply, so an entry that runs on a public model but refers to an unreleased one still fails it. This requirement is the first checkbox of the pre-flight checklist, the list included in the pull request template (`.github/pull_request_template.md`) of anthropics/claude-code-playground.